Margins are thin at a laundromat chain, where an agent clicks through a point-of-sale program with huge, easy-to-read buttons. It never needs a close-up view, yet the developer suspects every request pays for that ability. A second agent works in a browser, and a colleague wants to switch on all its extras.

Claude's computer use and browser use toolsets both let you disable members, the individual tools in the set, through `configs`, and doing so lowers the input token overhead. Disabling `zoom` in `computer_toolset_20260801` removes about 410 of the roughly 4,500 default tokens.

The count can also go up. Enabling all four optional members of `browser_toolset_20260801` adds about 880 tokens to its default of about 6,600. The developer can estimate each configuration with the token counting endpoint and confirm the exact figure in the response's `usage`.